**Our orchestrator used fake assistant messages to feed fresh project state to a long-running Claude agent. What's the agent-native replacement?**

If those messages were prefills on the last assistant turn, Claude 4.6 and later models and Claude Mythos Preview reject them with a 400 error. For a more complex agentic system, consider two other places to do context hydration, which means refreshing or injecting context as a run goes on.

The first is tools. Build tools that contain the context, then expose them or encourage Claude to use them based on heuristics, such as the number of turns that have passed. The second is context compaction: add the refreshed material while compaction takes place. For a very long conversation without that machinery, reminders in the user turn do the job.